**Signing the credential archive request on AWS**

*Porting a curl script that archives vault credentials over to Claude Platform on AWS. It sends `Authorization: Bearer` with an API key today. What replaces that?*

Anthropic's AWS example for this beta endpoint uses AWS SigV4 request signing. Three curl options handle it: `--aws-sigv4` names the region and the `aws-external-anthropic` service, `--user` supplies the access key ID and secret access key, and the `x-amz-security-token` header carries the session token.

```bash
curl https://aws-external-anthropic.$AWS_REGION.api.aws/v1/vaults/$VAULT_ID/credentials/$CREDENTIAL_ID/archive \
    -X POST \
    -H 'anthropic-version: 2026-10-21' \
    -H 'anthropic-beta: managed-agents-2026-04-01' \
    --aws-sigv4 "aws:amz:$AWS_REGION:aws-external-anthropic" \
    --user "$AWS_ACCESS_KEY_ID:$AWS_SECRET_ACCESS_KEY" \
    -H "x-amz-security-token: $AWS_SESSION_TOKEN" \
    -H "anthropic-workspace-id: $ANTHROPIC_AWS_WORKSPACE_ID"
```

`$AWS_REGION` appears twice, once in the host name and once in the signing string. The command has no bearer `Authorization` header.